Closing the quarter, an accountant named Beatriz needs Claude's Slack costs to the cent. She plans to take the proportions from the spending chart, multiply them out and book the results.

Those proportions aren't meant for that. The Claude Tag analytics page at `claude.ai/analytics/claude-tag` shows, for each billed category, its share of channel spend over the period you pick. The billed categories are Engaged, Proactive and Scheduled, while Monitoring (Claude reading the channels it belongs to) shows as not billed. The shares are approximate, so they serve to reveal which kind of work is driving spend. For exact amounts, Beatriz should use the invoice. She can still use the analytics page to explain, for example, whether recurring scheduled work or threads addressed to Claude made up the larger part.